**Design note: a service layer for Claude Fable 5.2**

This note describes a backend service that sends Messages API requests to Claude Fable 5.2 (`claude-fable-5-2`) for long analysis jobs. It records four design decisions.

**Limits are looked up in code.** The service asks the Models API for the limits and capabilities of Claude Fable 5.2. That API makes the information available programmatically, so the service does not depend on values copied by hand into configuration.

**Refusals have their own path.** A request to Claude Fable 5.2 can be refused by a classifier. The service includes a fallback, which means that it handles the refusal and retries the same request on a different Claude model. The team names that second model in configuration.

**Fast mode is reserved for jobs where someone is waiting.** Fast mode makes Claude Fable 5.2 produce output faster in Messages API requests, and it is billed at premium pricing. The team decided that the premium is worth paying for interactive jobs and not for overnight ones.

**Retention is confirmed before launch.** Using Claude Fable 5.2 means accepting 30-day data retention, which the model requires. An organization on Legacy ZDR (legacy zero data retention) cannot use it without express authorization from Anthropic. The launch checklist therefore includes a line for confirming which arrangement applies to the account.

One rule also covers every outgoing request: the service omits the sampling parameters `temperature`, `top_p` and `top_k`, because some of their values make Claude Fable 5.2 return a 400 error.